Usage history and account standing are what the Claude API goes by when it assigns limits to an organization. The assignment happens automatically, and continued use of the API can move the organization to a higher level over time. The level an organization is placed on is called its usage tier, and Claude API limits are defined per tier.